**I was browsing the claude.com changelog by category and assumed `claude plugin eval` would have its own "evals" feature label. Is that how it's tagged?**

No, the feature label on that entry is Plugins. The claude.com changelog tags the `claude plugin eval` entry in three ways: Feature is Plugins, Surface is CLI (the command-line interface), and Department is Engineering. The entry is titled "Test whether a change made a plugin better or worse with claude plugin eval", and it covers the command that runs a plugin's eval suite against Claude Code and returns scored results as JSON and an HTML report.